A platform engineer wants a deployment script to register his server for Zoom notifications, read back what is registered, and change the list later. According to the webhook subscriptions reference in the partner-built Zoom plugin (Anthropic's knowledge-work-plugins repository), the Webhook Subscriptions API handles all three on one path, `/webhooks/options`, and the HTTP method selects the operation.

`POST /webhooks/options` creates the subscription, with a body giving the endpoint and the events:

```json
{
  "notification_endpoint_url": "https://your-server.com/zoom/webhook",
  "events": [
    "meeting.started",
    "meeting.ended",
    "meeting.participant_joined",
    "recording.completed"
  ]
}
```

`GET /webhooks/options` returns the endpoint URL and the events list in that same shape. `PATCH /webhooks/options` updates the subscription, and its body contains an `events` array:

```json
{
  "events": [
    "meeting.started",
    "meeting.ended",
    "recording.completed",
    "user.created"
  ]
}
```